**Q: I've got the ID of the `Claude Code Review` check run on my pull request. What's the `gh` command to pull out how many findings there are?**

Read the check run's `output.text` field, whose first line is an HTML comment with Code Review's counts as JSON. Replace `OWNER`, `REPO` and `CHECK_RUN_ID`:

```bash
gh api repos/OWNER/REPO/check-runs/CHECK_RUN_ID --jq '
  (.output.text | split("\n") | first
 | scan("^<!-- code-review-severity: (.*) -->$")[0] | fromjson)?
  // error("no severity line")'
```

The GitHub CLI prints one count per severity, with keys in alphabetical order, such as `{"nit": 1, "normal": 2, "pre_existing": 0}`. The `normal` key counts Important findings, the bugs to fix before merging. To print only that number, add `| .normal` before the closing single quote. If the line is missing, the command prints an error instead of counts.